**The limits of the launch-review skill**

Anthropic's claude-for-legal repository on GitHub includes a plugin for product counsel called product-legal. Its launch-review skill directs Claude to read a product requirements document (PRD), check it against the team's review framework, and write a review memo. The skill also lists three things that it does not do, and each one leaves a task with a person.

The first concerns the product manager. The review is no substitute for talking with that person, because the PRD is often wrong or out of date. In the skill's words, "the review surfaces questions, a human asks them."

The second concerns sign-off. The skill does not approve the launch. Its role is to inform the approval.

The third concerns the risk calibration table, which records what usually blocks a launch at a given company and what is only noted for information. The skill does not calibrate retroactively. A launch may turn out fine, or badly, in a way that ought to change the table. When that happens, a human edits this configuration file:

```
~/.claude/plugins/config/claude-for-legal/product-legal/CLAUDE.md
```

The ending of a review divides the work in a similar way. Claude is told to close with a next-steps decision tree, as defined in the `## Outputs` section of CLAUDE.md, and to customize the options to what the review just produced. The skill states the split in one line: "The tree is the output; the lawyer picks."